**Q: How does GPLv3 deal with laws against bypassing technical protection measures?**

Section 3, "Protecting Users' Legal Rights From Anti-Circumvention Law," handles this. It states that no covered work (the licensed program or a work based on it) shall be deemed part of an effective technological measure under any law fulfilling obligations under article 11 of the WIPO copyright treaty adopted on 20 December 1996, or under similar laws prohibiting or restricting circumvention.

There is also a waiver. Whoever conveys a covered work, that is, enables others to make or receive copies, gives up any legal power to forbid circumvention of technological measures to the extent the circumvention is effected by exercising rights under the license. GPLv3 appears in the anthropics/skills file THIRD_PARTY_NOTICES.md as the license for FFmpeg 7.0.2.